**Q: I added `billing_group_tag` to our Claude apps gateway config and redeployed. I figured everyone already signed in would pick it up right away. No?**

Existing sign-ins don't pick it up on their own until they renew. `billing_group_tag` is the key in the `admin:` block of `gateway.yaml` that turns on spend logging by group, and developers have two ways to get the change: run `/login` in Claude Code, or wait up to `session.ttl_hours` for their sign-in to renew. If spend is missing from a group's total for someone who signed in before you set the tag, have them run `/login`. They also need Claude Code v2.1.327 or later, as does each gateway replica, and the `attributionProject` setting naming their group.